One question is worth settling before any setup work with AWS begins: does the company have a Business Associate Agreement (BAA) with Anthropic? A yes means that Enterprise Frontier Safeguards (EFS) is not currently available to that organization on Amazon Bedrock, where the feature is in beta. The counterparty matters here, because this availability limit is tied to a BAA with Anthropic itself.